**Q: I'd prefer not to bother our account rep. During the Enterprise Frontier Safeguards setup check on Claude Platform on AWS, which results mean I really have to?**

Two outcomes of the check for Enterprise Frontier Safeguards (EFS, currently in beta) send you to your Anthropic account team, and real traffic should stay off the workspace until you've talked to them.

The first is a shared bucket: the one selected under **Sealed Safety Data storage** already receives data from another workspace, so new objects in it can't confirm your change.

The second is on the Claude Console's Workspaces page. Select the workspace and read **Cases, transcripts** under **Data retention**. If that entry is absent, or it names a bucket other than your choice under **Safety Case and Transcript storage**, contact the team.